Jun is building a diff reviewer for Claude Code and finds that a sidebar can't show enough of two files side by side. He wants the reviewer to fill the screen and take keystrokes right away. A mod's pane can ask for exactly that through the `placement` field of `$.ui.open`.

Setting `placement` to `'full'` requests the whole terminal plus keyboard focus in fullscreen rendering, which a user turns on with `/tui fullscreen` at the Claude Code prompt.

```javascript
on('command.run', { command: 'review' }, async ($) => {
  await $.ui.open({ id: 'review', placement: 'full' })
  return {}
})
```

Two conditions apply. Claude Code must be v2.1.334 or later, and the call must respond to the user's command, prompt, or button press. Jun's `/review` command meets the second condition; a timer would not.